Show notes for a podcast host's episodes come back from the Claude API with two paragraphs describing how the transcript was read and which themes stood out. The notes themselves begin only after that, and producers wait through all of it.

The fix is to specify the output shape in the prompt, ideally with an example:

```
Reply in this shape only.
Summary: two sentences.
Topics: up to five short bullets.

Example:
Summary: A beekeeper explains winter hive care. She covers feeding and insulation.
Topics:
- Winter feeding
- Hive insulation
```

Given a shape, Claude stops narrating its way to the answer. Output tokens are written one at a time, so the missing narration comes off the time to finish.

A shape can also cut content the task needs. This one has no place for guest names or sponsor mentions. Run the new prompt against the eval, the product's quality test set, before shipping it.